**Does the Inference hooks check happen before or after Claude answers? I figured it reviewed Claude's reply afterward.**

Before. Inference hooks, available only to Claude Enterprise organizations, work as a verdict round trip. The content you chose to check, prompts and tool calls by default, goes out to an AI security server that your organization picks. The request is held until that server returns allow or deny, and only then does Claude process it.

What a deny does depends on your settings. With **Enforce verdicts** on and **Mode** set to **Allow the request** or **Block the request**, a deny blocks the request. In **Shadow mode**, your server still receives content and returns verdicts, but a deny blocks nothing. With **Enforce verdicts** off, the server is never contacted.